**Surely a deployment just points at an agent ID, so it always runs whatever that agent looks like today?**

That assumption is wrong for scheduled deployments in Claude Managed Agents (beta, header `managed-agents-2026-04-01`). A deployment, the object that starts a session on a cron schedule, keeps its agent version even when the agent changes. Editing the agent alone has no effect on which version the schedule fires.

To move forward, update the deployment and pass the same agent ID in `agent` again. That update moves it to the agent's latest version. You can check which version a trigger used in the deployment run record, whose `agent` field looks like this:

```json
"agent": { "type": "agent", "id": "agent_01ghi789", "version": 3 }
```